**Postmortem template, filled in: a progress counter that kept emptying the prompt cache on Claude Sonnet 5.5**

*Scenario.* A team runs long Messages API conversations on Claude Sonnet 5.5 with prompt caching, which lets a request read an already stored prompt prefix instead of writing it again. A release adds a short progress line to the top of the system prompt and refreshes it on every turn. Input spend climbs and stays high.

*Cause.* Anthropic measured this placement on October 20, 2026, with the 5-minute cache and a conversation of about 101,000 tokens. Twenty-five tokens placed at the front of the system prompt read nothing from the cache and wrote all 101,000. At list prices, the prompt side of that request cost $0.25 on Claude Sonnet 5.5.

*Why it persisted.* A new status line at the front wrote everything again. A single addition at the end of the system prompt also caused a full write, but the following request read the new prefix.

*Fix.* Move the line to the end of the newest user turn, or send it as a system message inside the conversation. Both placements read all 101,000 tokens and wrote only the new text. The mid-conversation system message cost $0.010 on Claude Sonnet 5.5.

*Latent risk.* Cost was not the only exposure. Anthropic's measured requests each sent an earlier thinking block back and left `prefix_mismatch_behavior` unset, and the API let the failing thinking blocks through. That is why the system prompt edits were accepted. On the Claude API, the same edit can get a 400 error on Claude Sonnet 5.5, as well as on Claude Fable 5.1, Claude Opus 5.5, and Claude Haiku 5.5.